An in-house commercial lawyer is considering contributing to a Claude for Legal plugin and asks which protections already apply across all of its tasks, so that he knows what stands behind any single one. In Anthropic's anthropics/claude-for-legal repository, these are the shared guardrails, and they live in each plugin's `CLAUDE.md` file alongside the practice profile. The repository's contributing guide names these:

- "Scaffolding, not blinders"
- source-tag discipline
- "verify user-stated legal facts"
- premise verification
- a destination check
- a cross-skill severity floor
- a pre-flight citation banner

Together they form what the guide calls the wide, plugin-level safety net. Their job is to catch what an individual skill's `SKILL.md`, the file of step-by-step instructions for one task, has missed. To see them for the plugin he cares about, he opens `<plugin>/CLAUDE.md`.